`secret-config.md` is the Claude for Manufacturing plugin file that governs rates, according to the plugin's `computed-figures.md` in Anthropic's claude-plugins-official repository. It applies whether a rate is read from an `MFG_*` variable or from the plant profile. The figures block, which is the table of numbers that a skill reports, names where the rate came from. The rate's value appears only where the audience rule allows.